**Q: What does the 20241022 bash tool definition look like, and what's optional?**

In the beta Messages API, `BetaToolBash20241022` has two fixed fields, `type: "bash_20241022"` and `name: "bash"`:

```json
{"type": "bash_20241022", "name": "bash"}
```

Five more fields are optional:

- `allowed_callers`, an array of `"direct"`, `"code_execution_20250825"`, `"code_execution_20260120"` or `"code_execution_20260521"`
- `cache_control`, a `BetaCacheControlEphemeral` object or null
- `defer_loading`, a boolean
- `input_examples`, an array of maps
- `strict`, a boolean

There is also a separate, later-dated definition, `BetaToolBash20250124`. When a `compaction` block (a summary of earlier messages) reports a tool by value in its `tool_changes` under the `compact-2026-09-04` beta, the definition appears as it was sent but without `cache_control`.